**Thinking blocks on return to the requested model**

Thinking blocks hold a Claude model's reasoning, and which model can read them matters after a fallback, where a second model answers a request that the first refused. No permitted fallback model can read the thinking of the model that declined. Going back works differently: when the conversation is again on the model first requested, that model reads both its own thinking and the fallback model's. One exception applies, covering the model pairs that work only on the cloud platforms listed in Anthropic's Preserved thinking documentation.